The audiobook publisher's blurb writer already runs on an Azure-hosted Claude deployment, and an editor asks the developer to try the Fable and Mythos families next. On Claude in Microsoft Foundry, neither family can be hosted on Azure.

Claude Fable 5.2, 5.1, and 5 (`claude-fable-5-2`, `claude-fable-5-1`, `claude-fable-5`) and Claude Mythos 5.2, 5.1, and 5 (`claude-mythos-5-2`, `claude-mythos-5-1`, `claude-mythos-5`) are offered only as Hosted on Anthropic, meaning an Anthropic-operated service on Anthropic infrastructure with the Global Standard deployment type. A trial therefore needs a new deployment with that hosting option.

Mythos adds more conditions. The three Mythos models have limited availability, and calls to them should authenticate with Microsoft Entra ID tokens. Claude Mythos Preview is a research preview that is open on Foundry to invited customers only.